**Can I actually do my bookkeeping inside Claude if I use QuickBooks, or does it just change things without asking?**

You can manage your books there, and you get to look at changes first. Intuit offers two plugins for Claude, one for QuickBooks and one for Accountant Suite. These plugins let businesses and accountants manage their books in Claude, and they let the user review changes before those changes are saved. So the review comes ahead of the save, whether you are a business owner keeping your own books or an accountant. Anthropic lists the Intuit plugins among its small business resources under the title "Bringing QuickBooks Financial Platform into Claude."